**Controlling files and egress without operating the whole service**

Files, outbound network traffic and command execution can all sit on hardware you manage while Anthropic still operates the agent. The boundary has an exception: what goes into a tool and what comes out is sent to Anthropic's side, so that the model can read the outcome and plan further work. In Claude Managed Agents this beta arrangement is called self-hosted sandboxes, and it replaces Anthropic-managed cloud sandboxes as the place where tools execute. Teams that want to operate every part of the service themselves need a different offering, self-hosted Claude Managed Agents.